**If I use both keyword search and embedding search in RAG, do I run one first and fall back to the other?**

The hybrid search strategy in Anthropic's Claude with Google Cloud's Vertex AI course isn't a fallback chain. The user's question goes to both searches in parallel: semantic search, which matches on meaning through embeddings, and lexical search, which matches exact terms with an algorithm such as BM25. The two result sets are then merged into a single, more comprehensive set, which gives better coverage.

For example, a question about incident "INC-2023-Q4-011" in a retrieval-augmented generation (RAG) pipeline is sent through semantic search and lexical search side by side, and what each one finds is combined afterward.